# What the Claude Cookbook cost optimization guide leaves to other resources

"Cost Optimization on the Claude API" is a Claude Cookbook guide published on August 9, 2026. It works through the Claude API's cost levers one at a time: prompt caching, input and output token management, agent-loop efficiency, the Batch API, and model and effort selection. Knowing where it stops is useful, because several neighbouring questions need a different resource.

**Building evals.** An eval is a set of test cases with expected outcomes that yields a pass rate. The guide relies on one throughout and states that cutting cost on your own workloads takes a robust eval suite, since without one you risk severe drops in quality. It does not teach eval construction. Readers who need that help are pointed to two starting places: "Demystifying evals for AI agents" and the webinar titled "Evals for AI agents: how product builders get the most out of every new model."

**Latency.** Making responses faster is a separate discipline from making them cheaper, with its own set of tradeoffs. The guide does not address latency optimization. At publication, its authors said that they planned to cover the subject in a follow-up cookbook.

**Commercial pricing.** Pricing that no request parameter sets falls outside the guide as well. Committed-use discounts and workspace spend limits are its two examples of this category.

**Products built on top of the API.** The Agent SDK, Claude Code and Managed Agents wrap the Claude API and several of its cost levers for you. The guide covers only the levers on the API itself.